`claude-haiku-5-5` and `claude-sonnet-5-6` are Claude API model IDs, the values that a Messages API request puts in its `model` field. The first selects Claude Haiku 5.5, the model for fast, cost-effective tasks. The second selects Claude Sonnet 5.6, the model for tasks that need both speed and intelligence.

```bash
ant messages create \
  --model claude-haiku-5-5 \
  --max-tokens 1024 \
  --message '{"role": "user", "content": "Name three primary colors."}'
```